A consultant who sets up automated support assistants for clients is drafting a timeline and wants to know whether an AI builder has shortened anyone's path to a first launch, and by how much.

One published figure comes from Cresta, whose Conductor is a natural language agent builder running on the Claude Agent SDK. Cresta reported, in Anthropic's October 5, 2026 profile, that Conductor cut initial deployment time roughly in half. The consultant should carry the conditions along with the number. It is Cresta's own report, it is approximate, it covers early use cases across Cresta and its partners, and it concerns initial deployment only. The Cresta team also says the initial build is only about 20% of the effort, with the other 80% going to testing, optimization, and continuous improvement afterward.